An hour before a supplier call, a purchasing lead at a furniture maker faces a long technical specification. He does not need to locate the file, since he knows where it is. He wants its main points and an answer to one question about finishes. The document sits in his company's Egnyte storage.

Among the 24 tools of the Egnyte MCP server, which the Claude marketplace lists at claude.com/marketplace/plugins/egnyte, six are for asking questions, summarizing and working with agents. A tool here is a named operation available to an AI agent. The two whose names refer to a document, and so fit his task most closely, are `ask_document` and `summarize_document`. The server also has `ask_ai_assistant`, and three tools whose names refer to agents: `ask_agent`, `get_agent_ask_status` and `list_agents`. Analysis is one of the abilities that the listing claims for the server, alongside search and retrieval.